# Comparing the status blocks of `anthropic_beta_external_storage`

The Anthropic Terraform provider, which is in public beta, includes a data source named `anthropic_beta_external_storage`. It describes External Storage: a bucket in an organization's own cloud account, to which Anthropic writes inference data from each workspace the bucket is attached to. The data source's read-only `status` attribute has four nested blocks: `active`, `available`, `draining` and `pending_configuration`. Three of them report on bucket checks.

| Nested schema | `healthy` (Boolean) | `last_checked_at` (String) | `removal_started` (Boolean) |
|---|---|---|---|
| `status.active` | yes | yes | no |
| `status.available` | yes | yes | no |
| `status.draining` | yes | yes | yes |

Every attribute in the table is read-only.

**What the three blocks share.** `status.active`, `status.available` and `status.draining` each carry `healthy` and `last_checked_at`, with the same definitions. `healthy` tells you whether the bucket passed its latest recorded check. `last_checked_at` tells you when that check ran, written as a String in RFC 3339 format.

**A limit that applies to all three.** The value of `healthy` can remain `true` after the bucket has stopped working. The provider's documentation therefore says not to use it for monitoring, and that warning is attached to the attribute in each of the three blocks.

**Where they differ.** Only `status.draining` has a third attribute, the Boolean `removal_started`, which sits alongside `healthy` and `last_checked_at` and concerns deletion of the storage. No other status of the data source exposes it, so the one path for reading it is `status.draining.removal_started`.